**Headers that `SELF_HOSTED_AGENT_PROXY_REDACT_HEADERS` can't list**

`SELF_HOSTED_AGENT_PROXY_REDACT_HEADERS` masks header values in the checks that Claude Code's self-hosted Agent Proxy sends to Anthropic, but some names are off limits. The proxy refuses to start if the list includes a header that Anthropic's check reads or that frames the request, such as `Content-Type`, `Content-Length`, `User-Agent`, `Origin`, or a method or path override. It also refuses any name containing `*`, and it refuses `Authorization`, whose value it removes from every check.